For a drafted journal entry to be one review away from posting, it needs its debit and credit, its memo and its support reference. The way to get all three is to list each one in the request, for instance "Dr/Cr, memo, and support reference." Spelling out every part of the output like this is a prompting technique for drafting entries in Claude Cowork.